**Security benefits of Tenant Restrictions**

Tenant Restrictions, Claude's network-level access control for Enterprise plans and Console organizations, offer four security benefits. Data loss prevention comes from blocking personal account usage on corporate networks. For compliance, the feature enforces data residency and access policies. Shadow IT control means preventing unauthorized Claude usage. The audit trail gives complete visibility into access attempts.